**When users want more frequent or differently styled status messages**

A product may need its agent to keep users better informed mid-task, or to phrase status messages in another way. With Claude Opus 5, the method is to state plainly in the prompt what a good update looks like and to include sample updates. Demonstrating the desired style usually works better for Claude Opus 5 than a set of rules about what to avoid.